Knowing which administrator reordered the permission policies, added one, or removed one doesn't require asking around, because the organization's Owners are told by email. The same message is sent for any setting change that alters what can run on users' devices, or where their Claude Desktop apps sign in or connect. It identifies the person responsible. These alerts come with the Enterprise Admin Console for Claude Desktop 3P.